A rollback checklist at a car-sharing service covers servers, sandboxes and the database, but says nothing about the programs that call those servers. The fleet-support agents run on self-hosted Claude Managed Agents, the target release is 0.17.0, and the company's clients send the `self-hosted-2026-12-01` beta.

That beta needs its own line on the checklist. Releases 0.17.0 and earlier can refuse `self-hosted-2026-12-01`, so clients left as they are might be turned away once the old release is running.

The step is to remove the `self-hosted-2026-12-01` beta from the clients, and to do it while they're stopped. It applies whenever a rollback returns the deployment to 0.17.0 or an earlier release.